Parsing user agents, retrieving astronomy data and looking up or converting timezones are all possible through one plugin in the Claude marketplace on claude.com. The parsing tools are `parse_user_agent` and `bulk_parse_user_agent`, the astronomy pair is `get_astronomy` and `get_astronomy_time_series`, and the timezone pair is `get_timezone` and `convert_timezone`. These six tools belong to the IPGeolocation.io MCP Server, the official MCP server from ipgeolocation.io.